**My friend on Pro added a Claude plugin and its connector just hooked itself up. I'm on our company's Team plan and can't even add the connector. Is something broken?**

Probably not; the plans handle this differently. A bundled connector is an MCP connector that comes with a plugin and gives Claude access to an outside tool or data source. On Free, Pro, Max, and Ultra plans, Claude may connect it when you add the plugin, or it may ask you to sign in.

On Team and Enterprise plans, adding a plugin's connectors for the organization is an Owner's job. If you can't add it yourself, ask an Owner to add it. After that, you still connect it using your own account.